**The MCP prompt workflow**

The workflow for prompts in the Model Context Protocol (MCP), with a Python server, has five steps:

1. Write and evaluate a prompt that is relevant to the server's purpose.
2. Define it inside the server with the `@mcp.prompt` decorator.
3. Let the client request the prompt at any time.
4. Provide arguments with the request, which reach the prompt function as keyword arguments.
5. Have the function use those arguments to customize the prompt content.

The result is a reusable, parameterized prompt.